# Measuring how agentic work is in Claude Enterprise

Unified Claude joins chat and Claude Cowork, so one conversation can hold both back-and-forth discussion and agentic work, meaning work where Claude runs code or handles files and hands back a finished result. Depending on the task, agentic work can use more tokens than a quick chat. Owners of a Claude Enterprise organization on usage-based billing have three instruments for measuring it, each at a different level of detail.

**The organization.** The Overview page of the Analytics dashboard carries a chart titled "How agentic is their work?", which is in beta. It describes how agentic the work is across the organization and gives the wider view across products.

**The member.** The Analytics API divides each member's unified Claude activity into two parts. One is chat. The other is sessions, a category that takes in both the cloud sessions where agentic work runs and the Cowork desktop app. Reading these figures over time shows how a member's balance between the two parts is shifting. Only the Primary Owner can turn the Analytics API on and create its key.

**The request.** OpenTelemetry streams Cowork events into observability tools the organization already runs. For every request in a Cowork session it supplies the model, the token counts, an estimated cost, and the duration.

One reporting change affects how spend reads alongside these measurements. After a member gets unified Claude, most of that person's chat and Cowork usage is reported on a line of its own named "Chat and Cowork unified". The way usage is counted and billed stays the same, but any comparison of spend from before and after the move has to take the new line into account.